An on-call helper for a web hosting company pulls server logs through several tools. Answers arrive slowly, and token use is high because whole log dumps land in the conversation when only a few error lines matter.

Both symptoms point to programmatic tool calling on the Claude API, in which Claude writes code that calls your tools inside a code execution container. Latency drops in multi-tool workflows because each call no longer needs its own pass through the model. Token consumption drops because Claude's code can filter or process the data before it reaches the model's context window, so the script can discard routine log lines and keep the errors.

Enable it by adding the code execution tool (`code_execution_20260120` or later) to the request and listing `"code_execution_20260120"` in each log tool's `allowed_callers` field.